**Environment variables available to Claude Code hooks**

Claude Code hooks, the shell commands that run automatically on session events, have access to environment variables that include:

- `CLAUDE_PROJECT_DIR`, the project root path.
- `CLAUDE_CODE_REMOTE`, which is true for web environments.
- `CLAUDE_ENV_FILE`, which SessionStart hooks use to persist variables.

The standard environment variables from the user's shell are accessible to hooks as well.